**What can be done with Claude Tag Slack workspaces from Python**

Claude Tag Slack workspaces can be listed, read and updated with the Anthropic Python SDK, but unlike Slack channels they have no create or delete method in the SDK reference. Listing is a GET to /v1/organizations/claude_tag/slack_workspaces and gives `SyncPageCursor[BetaClaudeTagSlackWorkspace]`. Reading (GET) and updating (POST) target /v1/organizations/claude_tag/slack_workspaces/{id} and each give a `BetaClaudeTagSlackWorkspace`. The beta resource is `slack_workspaces`, with `list`, `retrieve` and `update`.

```python
workspaces = client.beta.organization.claude_tag.slack_workspaces
page = workspaces.list(**params)
workspace = workspaces.retrieve(id, **params)
updated = workspaces.update(id, **params)
```